Several developers tell Ingrid, an Owner of their Enterprise organization, that Claude Code won't publish their dashboards as links. They are all signed in to claude.ai and using the CLI, so she turns to organization-level settings.

The links are Claude Code artifacts, live web pages published from a session to claude.ai, and two organization conditions can block them. The first is policy: artifacts are unavailable when HIPAA or Zero Data Retention is enabled for the organization. The second is encryption keys: in organizations that use customer-managed encryption keys (CMEK), artifacts are off by default and become available only if an Owner turns them on for the organization.

If CMEK is the cause, Ingrid can enable them with the **Artifacts** toggle under **Organization settings > Artifacts**. Members of a CMEK organization still can't share artifacts publicly.